A seller who wants to know which companies use a specific technology, and which senior people work at those companies, can ask for both from Claude. Technology stack is one of the available company search criteria, alongside industry, size, funding, hiring, and headcount growth. These searches run against Apollo's database through the Apollo.io connector in the Claude marketplace.